`/oc-status`, the outside counsel status-request skill in the litigation-legal plugin of Anthropic's claude-for-legal repository, is designed to run weekly. Automated scheduling, however, needs a scheduled-tasks integration, and the plugin does not bundle one. The skill's suggested workaround is a recurring reminder, for example Monday morning on the user's calendar, to invoke it by its full name:

```
/litigation-legal:oc-status
```